A night-shift supervisor worries that last year's schedule, which someone uploaded, will quietly become the plant's official hours.

The `onboarding` skill of the Claude for Manufacturing plugin has a guardrail for this: "Mined is not confirmed." It tells Claude to treat every value read from a file as inferred until the user says yes in the step that the file routes to, and to label it so, because a bare value reads as settled. The skill's example is *"three shifts, 07:00 / 15:00 / 23:00 (inferred, from Fairview-shift-calendar-2026.txt)"*. The supervisor is asked to confirm or correct, with the file named.

One question is asked directly in Step 4 regardless: the production-day boundary. A calendar shows when shifts start, but it does not show which day the 23:00 shift's output belongs to.